# How to put file names on Compliance API Activity Feed events

An event viewer built on the Compliance API Activity Feed often wants to show which file a person uploaded. The feed supplies an ID for that file but no name, so the name takes a second request.

**1. Start from the common fields.** Each item in the response's `data` array is an Activity object. It carries a unique `id`, an RFC 3339 `created_at` for when the event happened, `organization_id`, `organization_uuid`, an `actor` describing who or what acted, and a `type`. Fields specific to the type sit beside these, such as `claude_file_id` on file events and `claude_chat_id` on chat events.

**2. Skip `filename` and `title`.** On activities about a file, project document, or artifact, these two fields have been `null`, an empty string, or absent as of September 24, 2026. Activities recorded earlier than that date are affected in the same way.

**3. Resolve the ID.** Take the `claude_file_*`, `claude_proj_doc_*`, or `claude_artifact_version_*` ID from the activity and send it to the matching Compliance API metadata endpoint for files and artifacts. This call uses a Compliance Access Key that holds the `read:compliance_user_data` scope, which differs from the `read:compliance_activities` scope that reads the feed.

**4. Plan for rows that stay unnamed.** No name or title can be retrieved once the file, document, or artifact has been deleted, and none can be retrieved for an activity that lacks such an ID. Display whatever identifying fields the activity has.

**5. Let unfamiliar events through.** When `type` or `actor.type` holds a value the viewer has never seen, pass the activity along unchanged, and disregard fields the code does not expect. The viewer then continues to run as new activity types ship.